Step 5 of the Apollo plugin's enrich-lead skill, "Offer Next Actions", comes after the contact card has been presented. It has Claude ask the user which of four actions to take. The options are Save to Apollo, Add to a sequence, Find colleagues, and Find similar people. The last one searches for people with the same title or seniority at other companies.